**Why does `setTimeout` not exist in my Claude Code mod?**

*I assumed a mod's hooks module was ordinary Node.js, but I can't use `setTimeout` or Node's file APIs. What am I missing?*

The hooks module isn't a Node.js environment. It has no Node.js APIs, no timer globals like `setTimeout`, and no file or network access of its own. To touch files, start processes, or make requests, a Claude Code mod goes through the mods API, which every hook receives as its first argument, `$`, with namespaces such as `$.fs`, `$.process`, and `$.http`. Those calls run with the same permissions as the user running Claude Code. You do keep standard JavaScript and web APIs, so `URL`, `TextEncoder`, `AbortController`, and `crypto.subtle` are all available.